**I've built a few chat integrations, and my habit is to give each button a fixed, readable identifier and switch on it in the handler. I assume that's also the recommended way to tell Zoom chatbot button clicks apart?**

That's right. The Zoom plugin in Anthropic's knowledge-work-plugins GitHub repository has a button-actions example in its team-chat skill, and its routing tip for the Zoom Chatbot API is to use stable action IDs. It offers three samples:

- `approve_request`
- `reject_request`
- `open_ticket:123`

The first two are plain action names, while the third puts a number after a colon. In the pattern the example describes, each button in a card's `actions.items[]` has a unique `value`, and your handler routes on that `value` once Zoom sends `interactive_message_actions` to your webhook.